Giving a Claude API request the memory tool from C# takes one entry in `Tools` and does not involve the beta client path. The Anthropic C# SDK supports the tool on the non-beta `client.Messages.*` endpoint. The entry is a `ToolUnion` built around a tool object constructed with no arguments, and that object's class is `MemoryTool20250818`:

```csharp
var message = await client.Messages.Create(new MessageCreateParams
{
    Model = "claude-opus-5-6",
    MaxTokens = 1024,
    Tools = [new ToolUnion(new MemoryTool20250818())],
    Messages = [ new UserMessageParam { Content = "Hello, Claude" } ],
});
```